The header value `compact-2026-09-04` turns on on-demand compaction, the Claude API beta in which an application asks Claude for a conversation summary. It is needed in two places. The first is the request that asks for the summary. The second is each subsequent request whose `messages` include the signed `compaction` block, the object holding that summary. In the Python SDK the value is passed to `client.beta.messages.create` like this:

```python
betas=["compact-2026-09-04"]
```